**Q: We never wrote a supervisor guide for our immigration practice. I assume the memo skill just won't run until we do?**

It still runs. The `memo` skill in the legal-clinic plugin of Anthropic's anthropics/claude-for-legal repository does perform a pedagogy check, which means reading the supervisor guide for the practice area at this path:

```
~/.claude/plugins/config/claude-for-legal/legal-clinic/guides/<practice-area>.md
```

In that guide it looks for the `pedagogy_posture` setting, which governs how much of the memo the skill produces and how much the student does. The possible values are `guide`, `assist` and `teach`. If no guide exists, the skill uses `guide`. The same fallback applies when a guide exists but doesn't set a posture.